Pattern 6, "Divergent sum behind analytic continuation", belongs to the verifier patterns file of Anthropic's math-olympiad plugin. It applies when a divergent-looking sum is said to be "bounded by ζ(s)" or similar. The verifier mentally substitutes the boundary value of the claimed range into the bounding expression. A pole or ∞ there means the original sum diverges, regardless of what the continued function says elsewhere. The check catches claims like "Σ 1/n ≤ ζ(1)", where ζ(1) is a pole.